A dry-run mode is the next ticket for an engineer at a freight forwarding marketplace. Her job copies Claude's Slack configuration from a repository, and she wants the preview to highlight anything that could surprise a team, without flagging every wording tweak.

For a sync through the Claude Tag API, which is in beta and limited to Claude Enterprise organizations, three pending changes need checking beforehand:

- **A different guest policy.** This setting decides what Claude does while a Slack guest is present, and changing it can end running sessions.
- **A stored `false` being cleared.** The channel or workspace inherits the setting again, which can turn Claude on.
- **A `restrict` guest policy being cleared.** Claude may then answer while a guest is in the channel.

Two of the three come from removals, since a sync sets undeclared settings to `null`. The preview therefore has to list clears as well as new values.